**I'm building an MCP host app and wondering how tasks have to look to the user. Does SEP-1686 require a progress panel or something like that?**

It requires nothing of the kind. SEP-1686, the Model Context Protocol proposal on tasks created 2025-10-20, mandates no particular user interaction model. Tasks, the durable state machines that track a long-running request so it can be polled and its result fetched later, may be exposed through whatever interface pattern fits your implementation's needs. The presentation is your design decision. One caution: SEP-1686 documents the experimental tasks feature as shipped in the `2025-11-25` specification and omits later changes, so look to the current MCP specification for authoritative requirements.